**A check to make before calling `claude-opus-5-6`**

Before the first request that sets the model to `claude-opus-5-6` on Claude Models on Google Cloud (Anthropic managed), some customers have one thing to verify. This includes running a short "Hello, Claude" example that uses the model. If your organization has a ZDR arrangement, meaning zero data retention, find out whether it covers Claude Opus 5.6, and make the call only after that check.